What can Claude reach once a lawyer links it to a document system or a signing tool? It has the access that the lawyer has, because Claude connectors operate through the user's account in each connected tool. Whether Claude stops and asks before an action, for example sending an agreement out for signature, is governed by the permission setting the user has, so a prompt for approval depends on that setting.